Retention periods for Claude data aren't paused by disabling a customer-managed encryption key (CMEK), the key you keep in your own key management service. They keep running for as long as the key is disabled. Re-enabling the key later brings back access to the data that it protects, but the time spent with the key disabled has still counted toward those retention periods.